**Q: I subscribed inside the Claude iPhone app. I assumed Anthropic's support could reverse the charge since it's their product. Can they?**

They can't. A plan paid for on Claude for iOS is purchased through the Apple App Store, which means Apple processed the payment. Only Apple can review the request and issue a refund, and Claude's Support team has no way to access or refund App Store charges. Send your request to Apple at reportaproblem.apple.com, signed in with the Apple Account you used for the purchase. Refunds for App Store purchases are granted at Apple's discretion, so submitting a request doesn't guarantee approval.